A program manager supports several engineering squads and wants to see how every kind of building block fits together in one Claude plugin. The full-featured template in the create-cowork-plugin skill shows this. The skill is in the cowork-plugin-management plugin of Anthropic's knowledge-work-plugins repository, and the sample in `references/example-plugins.md` is called `engineering-workflow`. It uses skills, agents, hooks and MCP integration with tool-agnostic connectors.

```
engineering-workflow/
├── .claude-plugin/
│   └── plugin.json
├── skills/
│   ├── team-processes/
│   │   ├── SKILL.md
│   │   └── references/
│   │       └── workflow-guide.md
│   ├── standup-prep/
│   │   └── SKILL.md
│   └── create-ticket/
│       └── SKILL.md
├── agents/
│   └── ticket-analyzer.md
├── hooks/
│   └── hooks.json
├── .mcp.json
├── CONNECTORS.md
└── README.md
```

There are three skills: `team-processes` (with `references/workflow-guide.md`), `standup-prep` and `create-ticket`. The agent, `ticket-analyzer`, is for analyzing tickets, triaging incoming issues or prioritizing a backlog. Hooks are defined in `hooks/hooks.json`, while `.mcp.json` and `CONNECTORS.md` sit at the plugin root.